Lina's manager wants one sentence on how well the team's Claude prompt performs. Lina has a separate quality score for every test answer, some high and one low, and she does not know which to report.

A prompt evaluation workflow settles this with an average. In that workflow a grader scores each of Claude's responses, typically from 1 to 10. After all responses have been scored, the scores are averaged together, and that single figure is an objective measurement of the prompt's performance. The Claude Academy example has three responses scored 10, 4 and 9, which average to 7.66. Lina does the same with her own scores and reports the result. The average also gives her a baseline score to compare with the next version of the prompt.